**Q: What's an evaluator-optimizer workflow?**

It is a workflow that pairs two AI agents in an iterative cycle. As Anthropic describes it in "Common workflow patterns for AI agents—and when to use them" (March 5, 2026), one agent, the generator, produces content. A second agent, the evaluator, checks that content against specific criteria and gives feedback. The generator then refines its output based on the feedback, and the cycle repeats. It ends in one of two ways: the output meets the quality threshold you set, or the loop reaches a maximum iteration count. It is one of three patterns the article covers, alongside sequential and parallel workflows.